**Q: We want to serve several customers with self-hosted Claude Managed Agents. What's the right way to isolate them?**

Give each tenant its own deployment, because a deployment serves one tenant at one trust level. Each tenant's deployment needs its own:

- Database
- Server API key
- Workers, the programs that take work from the server and run the agent's shell and file tools

Apply the same setup to workloads at different trust levels. Trusted and untrusted code belong in separate deployments, and so do workers that reach systems that only some callers may use. Separate environments in one deployment don't keep trust levels apart, since every caller with a role can run sessions in every environment.